**`declined` and `confirmed` geometry estimates**

`approval.status` in the claude-for-manufacturing plugin's geometry estimate is moved out of `draft` only by the estimator, at Gate 3. When it reads `declined`, `quote-build` blocks rung 3 of its hours ladder for that line and runs the ladder without it. When it reads `confirmed`, a datum whose `basis` is `inferred` is allowed to proceed, because the estimator ruled on that datum at Gate 3. An inferred datum looks like this:

```yaml
  - { label: B, feature: "long side face", basis: inferred, source_ref: "drawing p1, KC-2 frame; feature not identified" }
```